`agent.model.inference_geo` is the attribute that reports an agent's inference geo pin in the Python SDK for Claude Managed Agents (beta). The pin is sent at creation inside the `model` dictionary, and the response carries the value back in the agent's `model` object. Below, an agent on `claude-opus-5-6` is pinned to US inference and the attribute is printed:

```python
agent = client.beta.agents.create(
    name="Geo-pinned assistant",
    model={
        "id": "claude-opus-5-6",
        "inference_geo": "us",
    },
    system="You are a helpful assistant.",
)

print(f"Inference geo: {agent.model.inference_geo}")
```